**Why does autocomplete show so many `BetaManagedAgents...ToolConfigParams` types? I expected a single one for Claude Managed Agents tool overrides.**

Anthropic's typed SDKs model each entry in the agent toolset's `configs` array (the per-tool overrides on `agent_toolset_20260401`) as a member of a union. The union has one member per built-in tool, so there are eight, including `BetaManagedAgentsWebFetchToolConfigParams`, `BetaManagedAgentsWebSearchToolConfigParams` and `BetaManagedAgentsBashToolConfigParams`. The remaining members cover `read`, `write`, `edit`, `glob` and `grep`.

The field that tells the members apart, the discriminator, is `type`, whose value matches the tool's `name`. Choose the member for the tool you are configuring. In Go, Java, C# and PHP you construct entries from these per-tool types, whereas Python, TypeScript and Ruby still take plain dicts and hashes with `name`, `enabled` and `permission_policy`.